`skills/rest-api/references/phone.md` is the Zoom Phone API reference file in the Zoom plugin, which lives at `partner-built/zoom-plugin` in Anthropic's knowledge-work-plugins GitHub repository. The file is an endpoint inventory: it lists each operation's HTTP method, path, summary and operation ID, grouped by tag, all under the base URL `https://api.zoom.us/v2`. Four of its tags are IVR with 2 operations, Line Keys with 3, Monitoring Groups with 9 and Outbound Calling with 24.